A ski resort's lift-operations channel in Slack goes dead all summer and floods on the first powder day. The developer who maintains it wants Claude to chip in unprompted and has to pick between two options that sound alike.

Both are reply modes in the Claude Tag API, a beta limited to Claude Enterprise organizations. With `automatic` (**Respond automatically** in claude.ai), Claude reads the channel and replies when it can help, but it can stop reading a quiet or a busy channel on its own. With `always_awake` (**Always awake**), Claude acts the same way except that it doesn't stop reading by itself. Since the lift channel swings between both extremes, the second fits:

```json
{"settings": {"reply_mode": {"type": "always_awake"}}}
```

That body goes to Update Slack Channel. The `always_awake` mode might not be available in a given channel.